**Q: What are my options if Wealth.com isn't connected when I ask for an estate and tax brief?**

If the estate-plan read or the tax look-back read returns `NOT CONNECTED`, the estate-and-tax-brief skill in Anthropic's Claude for Financial Advisors plugin has Claude say the platform isn't connected in this session and offer a fallback. You can connect it, or paste or upload a substitute. For the estate plan, that is a trust/estate summary such as a trust schedule of assets, an attorney letter or your own notes. For taxes, it is a prior-year return or tax summary. Claude is told not to wait: it writes the brief, marks the section "— pending estate documents" or "— pending tax documents" rather than guessing or estimating, and folds in anything you provide afterwards.